**Finding a tool name by subject on the NetSuite listing for Claude**

The tools on the NetSuite listing in the Claude marketplace can be located by the subject that appears in each name. The guide below covers eleven of them.

**When the subject is reports,** the listing includes `ns_listAllReports` and `ns_runReport`. A third name also mentions reports, `ns_report_filters_app`, but it belongs with the app tools below.

**When the subject is saved searches,** the matching names are `ns_listSavedSearches` and `ns_runSavedSearch`. As with reports, one name contains "list" and the other contains "run".

**When the subject is subsidiaries,** the name to look for is `ns_getSubsidiaries`.

**When the subject is accounting,** two names qualify. Accounting books appear in `ns_getAccountingBooks`, and accounting contexts appear in `ns_getAccountingContexts`.

**When the subject is nexus IDs,** the listed tool is `ns_getNexusIds`.

**When the name ends in `_app`,** it is one of the three app tools: `ns_selector_app`, `ns_report_filters_app` or `ns_prompt_library_app`. Their names refer to a selector, to report filters and to a prompt library.

Spelling matters when writing these names down. The report tool is `ns_listAllReports`, with "All", while the saved search tool `ns_listSavedSearches` has no such word. The nexus tool ends in "Ids" with a lowercase "d". The three app tools on the NetSuite listing use underscores between words instead of capital letters.